# Small words that limit a claim: reading Claude Platform announcements precisely

Qualifiers such as "beta", "some", "most" and "by default" tend to vanish when an announcement is retold. Four cases from Claude Platform show what is lost.

**"By default."** On January 7, 2027, API keys lost the ability to perform sensitive actions in a Claude Console organization, inviting members being one example. The release described a change to the default, and a retelling should keep that word.

**"Most."** Also on January 7, 2027, the Admin API became able to manage admins. The scope was most Claude Console organizations. A summary that says "every organization" overstates the release.

**"Some" and "beta."** On January 5, 2027, the Compliance API's user preferences endpoint started withholding saved instructions. Two limits applied. Only some members' instructions were withheld, and the endpoint was in beta at the time.

**"Beta" on an SDK.** Anthropic's Rust SDK carries the beta label as well. The crate is named `anthropic` on crates.io, and a project adds it together with `tokio`:

```bash
cargo add anthropic
cargo add tokio --features macros,rt-multi-thread
```

The second command is there because the example request runs in an async `main`, declared as follows:

```rust
#[tokio::main]
async fn main() -> anthropic::Result<()> {
    Ok(())
}
```

A dependency review that lists this crate should record its beta status beside the name.